BillingMart's MCP server treats two kinds of action differently when Claude works in a user's BillingMart workspace. According to its Claude marketplace listing, writes create drafts. Actions that send communications or move money are handled another way: they become requests for human approval, and those requests appear in BillingMart.